An event-planning agent built on the Claude API adjusts four things during a long session: its tools, its standing instructions, a one-turn reminder and how hard the model works. Each edit triggers fresh cache writes, because prompt caching matches on the exact prefix of the rendered prompt.

Each change has a cache-preserving form inside `messages[]`, after the cached prefix, and each form is gated separately:

- **Tools:** `tool_addition` / `tool_removal` blocks, behind beta `mid-conversation-tool-changes-2026-07-01` or `inline-tools-2026-09-15`.
- **Instructions:** a `{"role": "system", "content": "..."}` message, with no beta header.
- **Reminder:** a system message with `clear_at: "next_user_message"`, behind beta `mid-conversation-system-clear-at-2026-08-21`.
- **Effort:** a system message carrying `output_config`, behind beta `mid-conversation-output-config-2026-07-01`.

Model availability differs too. Claude Opus 5.5 supports all four forms, while Claude Opus 4.8 supports the first three but not the effort message, so the developer has to check each form against the model in use.